Li Wen is building a recipe-scaling tool for bakeries on the Anthropic API. A bakery owner testing it asks whether the recipes sent through the tool will end up teaching future Claude models, and Li Wen has been answering with a shrug.

She can give a precise reply. The Anthropic API is one of Anthropic's commercial products, as is Claude for Work (the Team and Enterprise plans), and Anthropic does not train its models on data shared while using them. There is one exception: a customer who chooses to take part in Anthropic's Development Partner Program. Participation is a choice, so as long as Li Wen has not opted into that program, the recipes passing through her API calls are not used for model training. The statement concerns commercial products; Claude Free, Pro and Max are consumer products and are covered separately.